**What data went into Impel's dealer roleplay agent?**

Two things, per Anthropic's case study: more than 150 thousand recorded Gong calls and Impel's entire Salesforce instance. Impel, which builds AI for automotive dealers, records every dealer-facing call, and Claude worked through that archive to build the training. Chief of Staff Benjy Kest described the job as "analyzing an amount of data that no team of even 20 humans could reasonably get through in two months."

The purpose was to encode the in-the-room judgment that veteran reps develop over years of experience. The resulting roleplay agent lets Impel's 150+ customer-facing reps practice hard dealer conversations in advance, before they face actual dealers.